On Monday morning, a team using Anthropic's On-Call Kit gets a triage-ready summary from Claude organized as what happened, what it means and what you should do; the `handoff` skill produces it. So that the next investigation starts smarter, the kit also keeps a running record that grows with each resolved incident, in the file `lessons.md`. A pattern that keeps recurring is moved up into the kit's reference files through a pull request.